Consider a session in Claude Managed Agents (beta) that builds a dataset under an outcome, meaning that a separate grader checks each attempt against a rubric. The first attempt lacks a required column, so the agent begins another iteration. The second attempt meets the rubric, the outcome is finished for good, and the session becomes `idle`. On the two `span.outcome_evaluation_end` events, the `result` for the first pass is `needs_revision` and the `result` for the second, terminal pass is `satisfied`.